`unsupported_charset` is triggered by a request header. On an upload or a `validate_archive` request to the Plugins API for Claude Enterprise organizations, a `Content-Type` header that names a charset other than UTF-8, ISO-8859-1 or US-ASCII gets this code with status 400. Send the request again with one of those three charsets, or with no charset.

```json
"details": {
  "error_code": "unsupported_charset"
}
```